Before any main container starts, the new pods at a rooftop-solar installer are already failing. The developer had just updated the stack that gives Claude access to the site-survey tools, and the pod status reads `Init:Error`, later `Init:CrashLoopBackOff`.

On a Helm install of a Claude Enterprise MCP tunnel, both statuses are diagnosed from the log of the container named `check`:

```bash
kubectl -n mcp-tunnel logs <pod> -c check
```

Here `<pod>` is one of the new pods, and `mcp-tunnel` is replaced if the install has another name.

What the log says determines the next move. A certificate error means checking the causes of `tls handshake failed`. Any other error names a value, which the developer corrects before applying the change.

This can't wait, because during a stalled rollout the old pods serve only until they restart.